**Q: Sometimes calling my lookup tool is nice to have, and sometimes my app can't continue without it. Do I ask Claude Fable 5.2 the same way in both cases?**

Keep `tool_choice` at `{type: "auto"}` for both, since forcing a tool returns a 400 error on Claude Fable 5.2, but put the instruction in different places.

For the ordinary case, write it in the `user` turn and name the tool.

When the application requires the call, use a mid-conversation system message instead: a `role: "system"` message appended after the latest `user` turn. Name the tool, state that the call is required for this turn, and tell Claude to open its response with it. Earlier turns remain untouched, so cache hits and thinking blocks stay valid. This option exists only on platforms that support mid-conversation system messages.